Advisors who need to research and compare portfolio solutions are the intended users of one connector in the Claude marketplace. Its listing says that the Vanguard model portfolio data it supplies lets them do that research and comparison and then move from analysis to implementation with conviction. The connector described this way is Vanguard Advisor Tools.